An online store's support assistant has a home-built refund tool, and the developer gave it a stricter rule than the default. Later, a maintenance script read the tool list, edited one entry and sent the list back. The refund tool's rule turned out to be `always_allow` again.

On Claude Managed Agents (beta), that rule is the custom tool's `permission_policy`. When updating an agent (the stored configuration) or a session, each custom tool's `permission_policy` must be part of the request. If it is missing, the policy goes back to `always_allow`.

Read-then-write scripts deserve particular care, because tools that were read from the API and passed along may no longer carry the field in the outgoing request. The developer should inspect the `tools` array before sending it and confirm that every custom tool still includes `permission_policy`. Java and PHP spell the field `permissionPolicy`, while C# and Go use `PermissionPolicy`.